**Must a stock-checking bot on the Claude API plan all of its steps before the first lookup, or can it adjust as results come in?**

It can adjust. With thinking, the feature that lets Claude reason through a problem before it answers, an agent can reason between its tool calls. A small inventory agent can look up one item, think about the result, and then make its next call. It can also keep that reasoning from one turn of the conversation to the next.

Carried-over reasoning has a cost: thinking blocks from earlier turns that stay in the context are billed as input tokens, and which blocks stay depends on the Claude model. To pace the whole loop, a task budget tells Claude how many tokens it has, as a target and not a cap.